**Workflow under `dev_overrides` for the Anthropic Terraform provider**

`dev_overrides`, set in `~/.terraformrc` to point Terraform at a checkout of anthropics/terraform-provider-anthropic, changes the usual command sequence. With a local build of the Anthropic Terraform provider running this way, the developer skips `terraform init` and runs `plan` or `apply` directly. One condition adds a step: a configuration that uses modules needs `terraform get` first.

```hcl
    dev_overrides {
      "anthropics/anthropic" = "/local/path/to/this/repo"
    }
```